**I assumed Anthropic keeps a saved copy of my MCP tunnel's token and just reads it back when I ask the Admin API to reveal it. Is that how it works?**

No. Anthropic does not store the token value. Each time you call the Claude Admin API's Reveal Tunnel Token endpoint, `POST /v1/organizations/tunnels/{tunnel_id}/reveal_token`, the tunnel's connection token is fetched live for that request and returned to you.

A live fetch doesn't mean a fresh token, though. You receive the tunnel's current value, which stays the same from call to call until the token is rotated. Also note that this endpoint is deprecated in favor of `/v1/tunnels` on the Claude API and will be removed after a migration window.